**Why one new file doesn't open the gates**

The load balancer for a wine-pairing chatbot is set to shift live users to a workspace the moment a new file shows up in the company's bucket. That trigger fires too early.

With customer-owned storage in Enterprise Frontier Safeguards (EFS, in beta), a workspace's Sealed Safety Data goes to a bucket in your cloud account, but Anthropic's servers don't all pick up the change at once. After new objects appear, wait 10 more minutes. Send only test requests until then, since Sealed Safety Data might go to Anthropic-managed storage.

The trigger fails completely when another workspace already sends data to the same bucket. New objects then don't show that this workspace's change took effect, so the developer should ask the Anthropic account team before sending real traffic.